**Is there any way to detect a specific cause, say the monthly spend cap, when the error shows up inside a Claude API stream?**

Yes, when the error event (an error sent after the stream started) has an error code. The code's dedicated class won't catch it, so read the code off the error and compare. In the latest SDKs, the accessor is `error_code`, as in Python, with these variants: TypeScript `errorCode`, C# `ErrorCode`, Java `errorCode().orElse(null)`, PHP `getErrorCode()`, Go `ErrorCode()` and Rust `error_code()`.

For the spend cap, compare against the string `"enforced_spend_limit_reached"`. Three languages use a different value: Ruby `:enforced_spend_limit_reached`, Go `anthropic.ErrorCodeEnforcedSpendLimitReached` and Rust `ErrorCode::EnforcedSpendLimitReached`. In Python, inside `except anthropic.APIStatusError as e:`, the test reads `e.error_code == "enforced_spend_limit_reached"`.